**Q: Say Claude makes four Canva options for my weekly post and one of them breaks. Three good ones seems like plenty to me. Why wouldn't it just show me those with the broken one alongside?**

The gotchas file of the canva-creator skill, part of Anthropic's small-business plugin, warns against exactly that. A design in a batch can fail through a job error, an expired preview URL or a rendered placeholder graphic. If Claude presents the partial carousel anyway, the owner sees three real designs and one gray "Show Image" rectangle. According to the file, the owner then loses trust in the rest of the carousel, even though the other three designs are fine. The skill therefore has Claude repair the broken design first and show the batch once every option has a verified preview.